**Smaller uploads, same invoice**

A genealogy research agent works through long chains of records. Its developer stops uploading the full history on each turn, watches request sizes shrink, and pencils a lower API bill into next quarter's forecast.

The forecast should stay as it was. Message threads, the Claude API beta behind this change (header `message-threads-2026-08-12`), alter neither pricing nor rate limits. The gain is smaller requests and a time to first token that stays lower and steadier as the conversation grows.

Thread errors need no budget line either. A request rejected with `thread_not_found`, `thread_fingerprint_mismatch`, `thread_already_continued`, `thread_continue_in_flight`, or `thread_unsupported_request` is stopped before the model runs and uses no tokens. The rejection leaves the thread untouched, and its expiry time stays where it was, so a rejected request doesn't keep an idle thread alive longer.